A proposal in a Model Context Protocol (MCP) Working Group can be accepted without any vote, simply because its announced deadline passed and nobody blocked it. The window is at least 5 days for a minor item and 10 days for a significant one, and staying quiet counts as agreeing. To stop acceptance, a WG Member documents an objection and includes alternatives or clear criteria for resolving it. SEP-2149, created 2025-01-15 and in Final status, names this default mechanism lazy consensus.